A competitor's job postings can signal its strategic direction, and customer ratings of its product can be found on G2, Capterra and TrustRadius. Claude is told to search the web for both, along with feature lists, product and pricing pages, packaging, launches, blog posts, changelogs, press coverage, analyst reports, social media and community discussions. This web search checklist belongs to the research step of competitive-brief, a skill in the product-management plugin in anthropics/knowledge-work-plugins.